**Will `keep: "all"` get me better advice from the advisor tool?**

*A colleague insists our advisor gives weaker plans because `clear_thinking` trims older thinking, and wants `keep: "all"` as a quality fix.*

The setting is worth making, but the benefit is cost. The advisor tool (beta on the Messages API, header `advisor-tool-2026-03-01`) lets an executor model consult a stronger advisor model. When the tool's `caching` option is on, the advisor's transcript is prompt-cached between calls. Any `clear_thinking` `keep` value other than `"all"` shifts that quoted transcript each turn, so the advisor-side cache misses and you lose the savings. Advice quality is unaffected. Setting `keep: "all"` makes the advisor cache stable again, and you should expect no change in the plans themselves.